Identity Propagation and Session Context is an area within the scope of the MCP Enterprise Interest Group. It defines how verified identity is surfaced and conveyed across Model Context Protocol (MCP) clients, servers and downstream services for policy enforcement and audit. The area includes spawned-agent and delegated-agent use cases: identity lineage, least-privilege for child agents, descendant revocation, and auditability across multi-agent chains. It is adjacent to authentication but distinct in focus.